Support agents at a bookkeeping-chat vendor have asked for a checkbox that switches on no-retention handling for any client who requests it. The developer should not build it as a simple toggle. On Claude Platform, marking an end customer (a client company) as eligible for zero data retention (ZDR) is an attestation. Setting `efs_edc_20261119` on the client's user profile, a beta update, tells Anthropic that the vendor established that client's eligibility in the way its terms require. Where the terms require records, the mark also says that the vendor holds them, and Anthropic might audit them.

So the control belongs after the eligibility check. For a match against Anthropic's eligibility list, the vendor records the list version's ID, the date, and the result for each client, and marks the profile only once those exist.